One test turns red in a tabletop game's rules-lookup bot after a dependency update. The bot streams Claude's answers from Amazon Bedrock, and the test compares the list of streamed event types with a snapshot recorded on the `anthropic` Python SDK 0.x. On 1.x the list lacks an entry that carried Bedrock's invocation metrics, although the answer itself is complete.

Nothing is broken. When streaming from Bedrock, SDK 1.x skips event types that it does not know, whereas 0.x yielded them to the caller. The only known case is the `amazon-bedrock-invocationMetrics` frame, which is the item absent from the new list. The developer can record the snapshot again without it. Any code that filtered the frame out can be deleted, while code that read the metrics from it no longer receives them on 1.x.